**GKE Agent Sandbox add-on: version requirements**

The Agent Sandbox add-on supplies the Agent Sandbox controller that self-hosted Claude Managed Agents requires on Google Kubernetes Engine (GKE). Its minimum cluster version is GKE 1.35.2-gke.1269000. A second version also matters: on clusters earlier than 1.36.3-gke.1767000, the install relies on the add-on's `v1alpha1` API. While that is the case, an automatic GKE upgrade can break the sandboxes, which are the pods where agents' shell and file tools run.